**Q: We run Claude Code on Google Cloud's Agent Platform and I thought all the feedback stuff was off there. So why do I keep seeing "How is Claude doing this session?"**

That prompt is the session quality survey, and it doesn't follow the default-off rule that covers metrics, error reports and `/feedback` reports on third-party providers. Surveys are on by default on the Claude API, Google Cloud's Agent Platform, Amazon Bedrock, Microsoft Foundry and Claude Platform on AWS.

The same variable disables them on all five:

```bash
export CLAUDE_CODE_DISABLE_FEEDBACK_SURVEY=1
```

Setting `CLAUDE_CODE_DISABLE_NONESSENTIAL_TRAFFIC` also stops the surveys, along with all other non-essential traffic. Responding to the rating prompt records only your rating.